**Q: Where do caching and deferred loading go on `browser_toolset_20260801` in the Claude API? Top level or inside `configs`?**

They go in different places, and `computer_toolset_20260801` follows the same rules. Each is a client toolset: one `tools` entry declaring a fixed set of member tools. `cache_control` belongs on the entry, never in member `configs`:

```json
{
  "type": "browser_toolset_20260801",
  "configs": {
    "javascript_exec": { "enabled": true }
  },
  "cache_control": { "type": "ephemeral" }
}
```

`defer_loading` is the reverse: set it per member inside `configs`, with the same value for every enabled member. If the members defer, leave `cache_control` off the entry and put the breakpoint on a non-deferred tool.

Neither toolset supports `strict: true` or `input_examples`, and `allowed_callers` accepts only `["direct"]`. The API rejects violations with an `invalid_request_error`.